The Roll Forward Reconciliation tab of the TRES Finance Ledger Reconciliation report has a column named "Historical Close - Expected Close". A non-zero value there means the roll-forward does not balance for that wallet and asset. Per the tres-report-analyzer playbook for Claude Code, Claude reports the number of balance IDs that pass versus fail, the top 5 largest discrepancies, and whether those discrepancies cluster on specific wallets or platforms.